**Is there something I have to configure before a spend limit on Claude Platform on AWS can be set?**

Yes: a limit needs at least one email recipient. With the Admin role, open `platform.claude.com/spending/spend-limits` in the Claude Console and add an address to **Email recipients** under **Organization limit**. That recipient satisfies both organization and workspace limits. If you only want a workspace limit, a recipient under **Workspace limits** is enough.

Then set the amount. For the organization, click **Set limit** or **Adjust limit** next to **Monthly spend limit** under **Organization limit**. For a workspace, go to **Workspace limits**, choose the workspace from the dropdown menu, and click **Set limit** or **Adjust limit** next to **Monthly spend limit** there.